**Q: Long turn, then several minutes of silence, then the agent picked up again. No error, nothing in the event stream. Normal? (Self-hosted Claude Managed Agents.)**

If the gap came about an hour into the sandbox's life, it fits the 1-hour limit. On Kubernetes and Docker Compose, a sandbox is stopped after about 1 hour, even mid-turn, and the same turn carries on in a replacement sandbox. Your client is sent no event for that switch, which explains the quiet stream.

How long you wait depends on the platform. The replacement usually starts within about 2 minutes on Docker Compose and within about 6 minutes on Kubernetes. Those are typical figures, so if your client treats silence as a failure, give it more slack than that.